# Worked example: fitting the Agent Proxy NetworkPolicy to one cluster

A team runs Claude Code's self-hosted Agent Proxy and its runners in a single Kubernetes cluster. An orchestrator starts runners through a `spawn-runner` hook, sessions call one in-cluster host, nothing monitors the health port, and the proxy's pod has no cloud identity.

The aim is a listener open only to runners (or to a TLS terminator ahead of it) and a health listener open only to monitoring, probes and load balancer checks, enforced over IPv4 and IPv6. Had the runners been outside the cluster, the internal load balancer's source rules would also need restricting to their network.

The example policy `agent-proxy-network` suits same-cluster runners. Its empty `podSelector: {}` covers all pods in `agent-proxy`. The runner rule reads:

```yaml
ingress:
  - from:
      - namespaceSelector:
          matchLabels:
            kubernetes.io/metadata.name: claude-runners
        podSelector:
          matchLabels:
            app: claude-runner
    ports:
      - port: 8443
```

A second `ingress` item opens 8081 to a monitoring namespace. Egress allows `kube-dns` on UDP and TCP port 53, plus `0.0.0.0/0` and `::/0` apart from blocked ranges.

The team makes four edits:

1. The hook now puts `app: claude-runner` on each pod it starts.
2. The 8081 item is deleted whole, `ports` included, because no monitoring or load balancer reads it.
3. Under `except`, for both IP families, they list pod and Service ranges, node and API server addresses, and the cloud metadata address. A pod whose identity used that metadata address would leave it off.
4. A new `egress` item allows the in-cluster host's pods and port. Their plugin matches cluster IPs, so they also allow the cluster IPs of DNS and that host.